The `send` subcommand of `ant beta:sessions:events`, part of Anthropic's `ant` CLI, can take its request body as YAML on stdin. The body is an `events:` list for a Claude Managed Agents session (beta), and `--session-id` names the session. A kickoff entry has `type: user.message` and a `content` list whose item has `type: text` and a `text` value. A heredoc is one way to supply it:

```sh
ant beta:sessions:events send --session-id "$SID" > /dev/null <<'YAML'
events:
  - type: user.message
    content:
      - type: text
        text: Summarize the repo README
YAML
```